**Q: If I spend a hill-climbing round on my Claude app just classifying eval failures, there's no diff to record. What goes in the log, and what happens next?**

Write the bucket counts to `vN/change.md`, the change file in that round's `vN/` directory, in place of the usual content diff. The counts show how many remaining failures fall under each root cause: artifact gap, grader disagreement, harness/infra, structural and variance. Summarize it as "N of the remaining M failures aren't artifact gaps," with what each cluster needs. Then dispatch fixes per bucket, such as a grader fix for grader disagreements and reorganization for structural failures, rather than running another content round against all the failures at once.